Zapier, as assessed by the discovery file of the build-connector skill in Anthropic's Small Business plugin, is a good fit when the need is a lookup or an action on demand, when volume is low, or when the alternative is a fragile custom build. The file calls it a poor fit for pulling large volumes of historical data, or anywhere a per-task cost would add up, because Zapier bills per task. Before committing to this path, Claude is told to check `zapier.com/pricing.md` for plan tiers and task billing and to put the estimate in front of the business owner.